A construction-bid analyzer written in Python runs on AKS. Its team has Entra Workload Identity and the Anthropic federation rule ready, and wants the Claude client to authenticate with the pod's own identity.

The Anthropic Python SDK supports Workload Identity Federation through `WorkloadIdentityCredentials`, passed as `credentials`. Its provider is a function that returns the Entra access token string:

```python
import os
from pathlib import Path

import anthropic
import requests
from anthropic import WorkloadIdentityCredentials


def fetch_entra_token_via_federation() -> str:
    response = requests.post(
        f"https://login.microsoftonline.com/{os.environ['AZURE_TENANT_ID']}/oauth2/v2.0/token",
        data={
            "client_id": os.environ["AZURE_CLIENT_ID"],
            "grant_type": "client_credentials",
            "scope": "api://<APP_ID>/.default",
            "client_assertion_type": "urn:ietf:params:oauth:client-assertion-type:jwt-bearer",
            "client_assertion": Path(os.environ["AZURE_FEDERATED_TOKEN_FILE"]).read_text(),
        },
        timeout=5,
    )
    response.raise_for_status()
    return response.json()["access_token"]


client = anthropic.Anthropic(
    credentials=WorkloadIdentityCredentials(
        identity_token_provider=fetch_entra_token_via_federation,
        federation_rule_id=os.environ["ANTHROPIC_FEDERATION_RULE_ID"],
        organization_id=os.environ["ANTHROPIC_ORGANIZATION_ID"],
        service_account_id=os.environ["ANTHROPIC_SERVICE_ACCOUNT_ID"],
        workspace_id=os.environ.get("ANTHROPIC_WORKSPACE_ID"),
    ),
)

message = client.messages.create(
    model="claude-opus-5-6",
    max_tokens=1024,
    messages=[{"role": "user", "content": "Hello from Azure"}],
)
```

`<APP_ID>` stands for the client ID of the app registration representing the Claude API audience. Requests are made as usual, while the SDK exchanges the Entra token and refreshes the Anthropic access token.